**Q: What kind of work is the Sunset Boulevard theme in Anthropic's theme-factory skill meant for? I have an event to promote and wonder whether it fits.**

Event promotions are one of its listed uses. Under the heading "Best Used For," the Sunset Boulevard theme names five kinds of work: creative pitches, marketing presentations, lifestyle brands, event promotions and inspirational content.

The theme is part of the theme-factory skill in the anthropics/skills GitHub repository, where a skill is a folder of instructions, scripts and resources that Claude loads dynamically for specialized tasks. Its file describes Sunset Boulevard as warm and vibrant, inspired by golden hour sunsets and suited to energetic and creative presentations.